**Q: Months of daily CSVs in our export folder. Does data-consolidate read all of them?**

It does not. When the export folder holds months of daily files, the data-consolidate skill in the Claude for Manufacturing plugin instructs Claude not to read everything. During discovery, the first step of the skill's workflow, Claude offers you a choice between two scopes: the latest drop of files, or a date range that you name. It then states which of the two it used, so the scope of the joined dataset is on record.